**Q: I'm new to the Anthropic Ruby SDK codebase. Rubocop handles formatting, but are there style points I have to remember on my own?**

Rubocop settles most formatting in anthropic-sdk-ruby, but its CLAUDE.md guide lists recurring manual points. Use double quotes unless the string itself contains them: `'{"a": 1}'` beats escapes, and that holds in YARD examples too. Put parentheses on calls with arguments inside methods and blocks. Use `alias_method`, bracketed symbol arrays, and the numbered block params `_1` and `_2`. When you write `Type === value` deliberately, fence it with `rubocop:disable Style/CaseEquality` rather than letting autocorrect rewrite it as `is_a?`.